**Q: Do I really need a full model search just to shave some spend? We're happy with our Claude model and prompt.**

If the model is current-generation and the prompt is already tuned, you can start at your present setting and sweep effort downward on your eval. Always add one extra probe, though: the next tier up at low effort. A sweep that finds quality fine and cost high has no trigger to escalate, so without that probe it never tests a cell one tier up that might be both cheaper and better. Measured cost bands of adjacent Claude tiers overlap, which is why tier order can't stand in for that test.